Debugging a failing CI run with Claude's help requires giving it sight of the workflow runs, job logs and test results for the PR where it was tagged. The Claude Code GitHub Action supports this once two settings are made. The action step receives an extra permission through its input:

```yaml
- uses: anthropics/claude-code-action@v1
  with:
    additional_permissions: |
      actions: read
```

The workflow itself must grant the same access in its `permissions` block:

```yaml
permissions:
  contents: write
  pull-requests: write
  issues: write
  actions: read
```

The permission needed in both spots is `actions: read`.